**Q: My understanding is that the Readwise plugin for Claude is read-only, so Claude can look things up but can't change my library. Is that right?**

A: No, the Readwise plugin for Claude can write as well as read. On the reading side, it lets you search your Readwise highlights and your Reader documents semantically, meaning by what the text is about. On the writing side, the plugin's listing in the Claude marketplace names four actions: saving new documents, creating new highlights, moving documents and tagging them. The listing ends that list with "etc.", so those four are examples and not the complete set of what the plugin does.